Organizations that rely on Bedrock Mantle, or on a custom Bedrock base URL, cannot use either one with Claude in Excel, PowerPoint, Word, or Outlook. Both are unsupported by the Claude for Microsoft 365 add-in, whose settings admins can manage through the Enterprise Admin Console under the beta that Anthropic announced on November 20, 2026.